The `body` argument of `client.beta().webhooks().verify(&body, &headers)` in the Rust SDK must be the raw request body of the webhook delivery. This method checks the signature and timestamp of a Claude Managed Agents (beta) delivery and parses the event itself, so the handler passes the body as it arrived, with no parsing beforehand.

```rust
// body is the raw request body
let event = client.beta().webhooks().verify(&body, &headers)?;
```